Email addresses seemed the friendliest way to identify librarians, so a library network set `subject_claim: email` in an `auth.issuers` entry of its self-hosted Claude Managed Agents server. Afterwards the agent tokens, which the server signs for its cataloguing agents, carried no `actor_sub` or `actor_iss` claims.

The cause is `stable_subject`, which defaults to `false`. When `subject_claim` names anything other than `sub` or `oid`, that default makes agent tokens omit both claims. Setting `stable_subject: true` is the operator's confirmation that the provider never changes a person's value of the claim and never hands it to someone else. The server doesn't check this.

The network's provider changes addresses when people change names, so `true` would be a false statement. Returning to `sub`, the default subject claim, avoids the omission, because `stable_subject` doesn't apply to `sub` or `oid`.